**Q: Am I right that math-olympiad checks all of its verifier patterns even on the smallest tier, with nothing trimmed for Haiku?**

You are. The math-olympiad skill, a competition math plugin in anthropics/claude-plugins-official, runs its pattern sweep over all 12 patterns at every tier. The patterns are specific adversarial checks on a proof, kept in `verifier_patterns.md`. What `model_tier_defaults.md` changes is the role they play. For Haiku, it says the model "can follow a checklist" and that the patterns are the scaffold. The Sonnet entry simply sweeps all 12. The Opus tier also covers all 12, but each pattern is given its own dedicated agent.